**Q: growth-pulse (Anthropic Small Business plugin): which tools does it read, and what from each?**

Its data sources include these:

- **HubSpot:** deals by stage, new contacts, lead source, win rate, cycle time and stalled deals.
- **PayPal, Stripe and Square:** revenue trend, transaction counts and refunds.
- **Shopify:** orders, SKU-level revenue and repeat purchase rate.
- **QuickBooks:** realized revenue, described as "the number the books agree with."
- **Mailchimp:** campaign, e-commerce and audience-growth analytics, with revenue attribution on campaigns.
- **Gmail or Microsoft 365:** inbound inquiry volume and response times.
- **Public reviews:** recent ratings and review text, gathered through web research.

TikTok Ads is also a source for ad spend and results. Claude uses whichever of these are connected to judge whether the business's growth is working.